**Q: I've always thought a key for calling Claude has to be a personal thing, one developer and one key. Is that the only type?**

It isn't. The key that calls Claude through APIs such as Messages, Files, and Managed Agents is the Developer API key, and it comes in more than one type. Personal keys are one type, and service account keys are another. A service account is a named identity in your organization that isn't a person. Both types belong to the Developer API key family, which the Claude Console labels simply "API key". Keep them separate in your mind from the Admin API key, a different kind of key that manages and reports on an organization and can't call Claude.